# Worked example: reading the events of one streamed tool call

Meridian, a fictional engineering consultancy, runs a Python support agent on the Claude Messages API. In this September 2026 example, whose code uses Claude Sonnet 5 (`claude-sonnet-5`), an employee asks "What's the status of the pump station job?" and the response is streamed. Results may differ on newer models. The stream consists of server-sent events, small JSON messages that each have a `type`. These five make up the tool call:

```text
{"type": "content_block_start", "index": 0,
 "content_block": {"type": "tool_use", "id": "toolu_01",
                   "name": "lookup_project_status", "input": {}}}
{"type": "content_block_delta", "index": 0,
 "delta": {"type": "input_json_delta", "partial_json": "{\"project_"}}
{"type": "content_block_delta", "index": 0,
 "delta": {"type": "input_json_delta", "partial_json": "id\": \"MEG-2"}}
{"type": "content_block_delta", "index": 0,
 "delta": {"type": "input_json_delta", "partial_json": "026-0142\"}"}}
{"type": "content_block_stop", "index": 0}
```

**Event 1** opens the content block, the part of the response that holds this tool call. Its `content_block` has the type `tool_use`, the call's `id` (`toolu_01`) and the tool's `name` (`lookup_project_status`). The `input` is still `{}`.

**Events 2 to 4** fill the block. Each `delta` has the type `input_json_delta` and carries a `partial_json` string. The first break falls inside the key `project_id`, and the second falls inside the value `MEG-2026-0142`. Joined in order, the three strings read `{"project_id": "MEG-2026-0142"}`.

**Event 5** closes the block.

This call happens to use three deltas. The general shape is one `content_block_start`, one or more `content_block_delta` events and one `content_block_stop`. All five events above show `"index": 0`, the index of the block that they belong to.